"Unexpected event" fills the crash reports of a wine pairing app. Its developer listed the handful of events seen in a first test against the Claude API and throws an exception for everything else.

A Messages API stream can contain more than the core flow of message and content block events. Any number of `ping` events might be scattered through the response:

```sse
event: ping
data: {"type": "ping"}
```

Adding `ping` to the list fixes today's crash and leaves the design flaw in place. Under Anthropic's versioning policy, new event types may be added, so code that reads the stream should handle unknown types gracefully. The app can act on the types it needs, such as `content_block_delta`, `message_stop` and `error`, and skip an unrecognized `type` without failing.